**How an MCP client continues a tool call that stopped for more input**

An MCP client whose tool call came back incomplete doesn't resume the original request, because the incomplete response terminated it. It issues a fresh request with a different JSON-RPC id, repeats the tool's name and arguments, attaches the answers it collected and returns the opaque state string that the server supplied. This retry pattern is the ephemeral tool workflow of SEP-2322, Multi Round-Trip Requests (created 2026-02-03, Final status, kept as a historical record). Below, id 3 retries a call first sent as id 2.

```json
{
  "jsonrpc": "2.0",
  "id": 3,
  "method": "tools/call",
  "params": {
    "name": "get_weather",
    "arguments": { "location": "New York" },
    "inputResponses": {
      "github_login": { "action": "accept", "content": { "name": "octocat" } }
    },
    "requestState": "foo"
  }
}
```